A `format` parameter on `sampling/createMessage` was sketched in SEP-1577 (Sampling With Tools, created 2025-09-30) as an out-of-scope follow-up for the Model Context Protocol (MCP). It would give servers requesting model output more explicit, simpler JSON schema support:

```typescript
format: {
  type: "json_schema",
  "schema": {
    "type": "array",
    "minItems": 5,
    "maxItems": 100
  }
}
```

Unlike tool inputs, which require an object with properties, this shape would permit other schema types, such as the top-level array of 5 to 100 items shown here.